**Two outcomes for `null` when undoing a Claude Tag mode**

Undoing a participation change by writing `null` has a result that depends on the target. A workspace, or a Slack channel that stores no mode, stays as it was. A channel that does store one answers with `400`. Once saved, the value can be replaced but never removed, so default behavior comes back by storing `{"type": "automatic"}`. This rule belongs to the `reply_mode` setting of the Claude Tag API, which is in beta for Claude Enterprise organizations only.